**My Claude Code status line is exactly as wide as my terminal, yet the end gets chopped off with `…`. How much room do I really have?**

Four columns less than the terminal. Claude Code adds spacing on each side of the status line, so keep each line at least four columns narrower than the terminal to avoid the `…` cutoff. Claude Code gives your script the terminal width in the `COLUMNS` environment variable, so in Bash:

```bash
max_width=$((COLUMNS - 4))
```

An 80-column terminal gives a `max_width` of 76. If you've set `padding`, the optional `statusLine` field that adds extra horizontal spacing, also subtract twice its value from `max_width`. With a `padding` of 2, the 76 drops to 72.